**Text after tool results is always allowed, isn't it?**

*I put my `tool_result` blocks first and a note last, as usual, yet the Claude API returned a 400 naming a server tool.*

There is an exception. An assistant turn can call your client tools and also a server tool, one that Claude runs internally, whose `server_tool_use` block has no result block yet. In that situation your `user` reply must consist of `tool_result` blocks alone. Trailing text ends the turn early, and when Claude called the server tool directly, the request fails with a 400 error identifying the unresolved server tool. Remove the note, send only the client tool results, and keep the same `tools` array.